The DrugBank plugin for Claude helps users discover modality-fit targets. In the plugin's Claude marketplace listing, the term means validated targets where the incumbent drugs carry liabilities that the user's own modality could address. The plugin looks for these targets in DrugBank's Biopharma OS data, the knowledge graph that links scientific and commercial information.